A Claude Team plan that signs in through PingOne or PingFederate can provision users with JIT (just-in-time) provisioning, and its admin leaves out one step of the Ping Identity setup. Only Enterprise plans and eligible Console organizations can carry out that step, which enables SCIM provisioning from Ping to Claude.